A `tab_id` in the browser use tool (`browser_toolset_20260801`) on the Claude API has no prescribed format. It labels one browser tab so Claude can refer to it, and your application chooses the value: the page identifier from your automation library works, and so does a counter of your own. The string must be non-empty and stable. Reuse is restricted, too: while an earlier result still lists a tab as open under a given identifier, that identifier cannot be assigned again.